**Finding nothing always counts as a failed action in the email-agent demo, doesn't it?**

Not always. Two example action templates in the email-agent demo (anthropics/claude-agent-sdk-demos, TypeScript) handle an empty result in opposite ways. "Summarize CEO Weekly Updates" treats it as a failure. When the search returns no emails, the handler exits early and never calls the AI:

```typescript
if (emails.length === 0) {
  return {
    success: false,
    message: `No CEO weekly updates found in the last ${weeksBack} weeks`
  };
}
```

"Label Urgent Customer Support Emails" reports success in the comparable case. If no email matches its urgency rules, it still returns `success: true`, with the message "No urgent support emails found". Each handler sets `success` itself, so you decide in your own template which outcome an empty result represents.